**`input_json_delta` in streamed browser use responses**

`input_json_delta` is what delivers a tool call's `input` when a Claude API response is streamed. For the browser use tool (`browser_toolset_20260801`), each member tool's `input` arrives as one complete `input_json_delta` rather than as fragments. A member tool is an individual browser action such as `left_click` or `type`. Your application should wait for the turn to finish before it runs the batch, meaning the set of calls in that turn.